# Code review: a workspace-switching script for the `ant` CLI

A teammate submitted this script for the `ant` CLI, the Claude Platform command-line tool. It is meant to point the profile `other-ws` (a named, stored sign-in) at a new workspace and then list models. The pull request also proposes running it in CI.

```bash
ant profile set workspace_id wrkspc_01... --profile other-ws
ant --profile other-ws models list
```

**Line 1 is well formed.** `ant profile set` takes the key, the value and then `--profile` with the profile's name, and `workspace_id` is one of its writable keys.

**Line 2 runs with the old token.** Setting `workspace_id` records the target workspace in the profile config. It doesn't rebind credentials that the profile already holds, so the request still uses a token scoped to the earlier workspace. For use on a developer's own machine, add a sign-in between the two lines:

```bash
ant profile set workspace_id wrkspc_01... --profile other-ws
ant auth login --profile other-ws
ant --profile other-ws models list
```

Note that the added sign-in also makes `other-ws` the active profile, because it names the profile with `--profile`.

**The corrected script doesn't belong in CI.** `ant auth login` runs a browser-based OAuth flow against the Claude Console, and even its `--no-browser` form needs someone to paste a code back into the terminal. CI jobs, like servers and containers, are non-interactive workloads, and Workload Identity Federation (WIF) is the authentication method that Claude Platform provides for them.

**Verdict.** Merge the three-line version as a local helper, and set up the CI job with WIF.